**Doesn't the code execution tool run on my server, same as the Bash tool I wired up? I expected them to see one filesystem.**

They run on different machines. The Claude API's code execution tool runs in Anthropic's sandboxed container. A client-provided tool, meaning one that your application supplies, such as a Bash tool or a custom REPL, runs in a separate environment that you control. With both in a request, Claude is working in a multicomputer setup, and variables, files and state do not persist from one side to the other. A CSV written in the sandbox isn't on your server, and a variable defined in your REPL doesn't exist in the sandbox. To move a result across, Claude has to include the output explicitly in a later tool call.